**Q: I'm new to Claude and just noticed the Projects feature. I mostly use single chats now, so what would make someone set up a Project?**

Anthropic's March 2026 "Skills explained" guide gives four reasons to choose a Project, which is a self-contained workspace with its own chats and knowledge base. The first is persistent context, meaning background knowledge that should inform every conversation. The second is workspace organization, with separate contexts for different initiatives. Team collaboration is the third, offering shared knowledge and conversation history on Team and Enterprise plans. The fourth is custom instructions that set a project-specific tone, perspective or approach. Anthropic's example is a "Q4 Product Launch" project holding market research, competitor analysis and product specifications, which every chat in the project can access without re-uploading.